Who needs to be on the call? A project manager at a concert-venue seating app is scheduling the session where the company's Amazon S3 bucket gets hooked up to receive Claude's safety data, and so far only the AWS engineer is invited.

Add an Organization Admin. For customer-owned storage in Enterprise Frontier Safeguards (beta), which keeps a workspace's Sealed Safety Data in your own cloud account, an Organization Admin in the Claude Console is the one who gets the setup file and connects the bucket.

If the team scripts parts of the setup with the Admin API, every request needs an access token with the `org:admin` scope, and the account behind that token must have the admin role. With the `ant` CLI or an SDK, the token goes in `ANTHROPIC_AUTH_TOKEN`, with `ANTHROPIC_API_KEY` unset, because the API key is sent when both are set.